**Our pause handler occasionally never runs, though compaction clearly kicked in. What's slipping past?**

*Python SDK, `pause_after_compaction` is `True`, handler guarded by:*

```python
if response.stop_reason == "compaction":
```

Most likely a refusal. In threshold compaction (beta `compact_20260112` edit, Claude Messages API), the API also pauses when safeguards block the summary, and that response has stop reason `refusal`. Your condition is false for it, so the handler is skipped.

Every pause does include a `compaction` block, so test for that:

```python
paused = any(block.type == "compaction" for block in response.content)
```

Inside the handler, check the block's `content`. It is `None` when no summary was written, including the blocked case, and you should then continue with the original messages. For a refusal, `stop_details` gives the policy category, if any.